**Do I still need my old beta headers on a newer Claude model?**

*We send `effort-2025-11-24` and call the beta client everywhere.*

Only the ones your target model requires. `/claude-api migrate`, from the `claude-api` skill in Claude Code, removes beta headers the target model doesn't need. Examples are `effort-2025-11-24`, `fine-grained-tool-streaming-2025-05-14` and `interleaved-thinking-2025-05-14`. As part of that cleanup it switches calls back to the non-beta method:

| Language | From | To |
| --- | --- | --- |
| Default form | `client.beta.messages.create()` | `client.messages.create()` |
| Go | `client.Beta.Messages.New()` | `client.Messages.New()` |
| Java | `client.beta().messages().create()` | `client.messages().create()` |
| C# | `client.Beta.Messages.Create()` | `client.Messages.Create()` |
| PHP | `$client->beta->messages->create()` | `$client->messages->create()` |